# Four safety refinements in Claude Code 2.1.261 and 2.1.265

Permission checks depend on describing an action accurately. Two Claude Code releases in September 2026 corrected cases where the description or the detection fell short.

**Diagram links count as uploads.** Some public diagram renderers accept the content to draw inside the URL. Claude Code 2.1.261 (September 4, 2026) changed auto mode, the mode that approves actions automatically, to treat a link that packs content into such a URL as an upload to that site. It stopped auto-approving these links unless the user had asked for one.

**More forms of `rm -rf` trigger the prompt.** Claude Code shows a safety prompt for dangerous `rm` commands. In 2.1.261 the prompt was extended to `rm -rf` applied to positional parameters (shell values such as `$1`) and to `rm -rf` inside double-quoted `sh -c` scripts.

**Other people's artifacts are untrusted.** An artifact is a page published with the Artifact tool. With 2.1.265 (September 8, 2026), when the tool read an artifact that someone else wrote, its summary handled the page as untrusted content. Instructions embedded in the page were flagged and no longer relayed.

**The `.claude` folder option states its real scope.** Also in 2.1.265, the permission option for the `.claude` folder was reworded to match what it grants. Choosing it allows edits to files in the project's `.claude` folder (or in `~/.claude`), and the permission lasts for the session.